Security, scale, and compliance are the enterprise customer needs that Anthropic says a partner's product should be designed for. The product should also be powered by Claude. Companies building products that fit both descriptions are the ones Anthropic says it is looking for as partners on the Claude Marketplace, where enterprise customers can buy Claude-powered tools using some of their existing Anthropic commitment.